The canva-creator skill in Anthropic's small-business plugin gives Canva's hard rate limit as 100 requests per minute per token. Its reference estimates about 5 API calls per design: 1 `POST /autofills`, 1 `POST /exports` and about 3 polling rounds against `GET /autofills/{job_id}` and `GET /exports/{job_id}`. It names about 15-20 designs per minute as a safe ceiling. Polling should run every 3-5 seconds, since faster polling burns quota without speeding up completion.